**I've been making things with AI for a while, and I'm curious what the five role names in Claude Academy's creative course are actually for. Do they all come with the same responsibilities?**

The Claude Academy course "AI Fluency for Creative Work" presents the five roles (No AI, Consultant, Tool Builder, Co-Creator and Medium) as a vocabulary for decisions. They give you words for the shapes that a Delegation decision tends to take, so you can name which role a given use of AI occupies. The roles are not interchangeable on Diligence, either: each of the five has its own Diligence profile. Working with AI as a Consultant, for example, has a different profile from working with it as a Co-Creator.